`schema_enforcement_failed` is a stop reason that Claude Opus 5.6 can return with structured outputs or strict tool use, the two features that hold output to a schema. It marks the rare response that doesn't match the schema. Amazon Bedrock returns an error in that case instead. Claude Opus 5.5, the earlier Opus models back to Claude Opus 4.1, Claude Sonnet 5.5, and Claude Sonnet 5 don't return this value, so code migrating from them should move to the latest version of its SDK.